Puzzle generation for an escape-room company needs Claude to reason before answering, since each clue must depend on the last. The developer has pasted snippets from several tutorials and can't tell which setup belongs to which model.

Claude Platform splits thinking across three pages, each answering a different question.

- `https://platform.claude.com/docs/en/build-with-claude/thinking.md` gives the thinking configuration per model and explains how thinking relates to effort. It settles which setup matches the company's model.
- `https://platform.claude.com/docs/en/build-with-claude/adaptive-thinking.md` covers adaptive thinking setup and effort levels, with usage examples for Claude Opus 5.6.
- `https://platform.claude.com/docs/en/build-with-claude/extended-thinking.md` covers extended thinking parameters, the requirements on `budget_tokens`, and usage examples.

A snippet containing `budget_tokens` should be checked against the extended thinking requirements. A developer building the puzzles on Claude Opus 5.6 will find matching examples on the adaptive thinking page.